The company behind a car-wash membership bot uses an HTTP library that retries timed-out requests on its own, sometimes minutes later. For most calls this is welcome. For renewing a customer's Claude credentials it is dangerous.

Linked billing refresh tokens on Claude Platform work once. The only exception is a single repeat within 30 seconds, which exists to recover an answer you lost, such as a response that never arrived. A refresh token sent again more than 30 seconds after its first use ends the customer's connection, and the car-wash operator must be linked again. An automatic retry could land outside that window, so turn retries off for the refresh request in the HTTP client and also in any proxy on the path. Claude Platform OAuth is a Beta Service, and this behavior can change.